"NOT A SUBSTITUTE FOR OUTSIDE COUNSEL" is the notice that opens the memo template of subpoena-triage, a skill in Anthropic's claude-for-legal litigation-legal plugin. It describes the memo as a structured classification and scoping read meant to support fast decisions on deadlines, holds and engagement. According to the notice, every rule reference is a starting-point heuristic. Jurisdiction-specific analysis, finalizing objections, motions practice and merit calls on privilege require licensed counsel familiar with the forum, and outside counsel should be engaged for any subpoena above routine third-party document scope.